**Browser tool plus computer use in one request: possible? Same coordinates?**

Possible, yes; same coordinates, no. The browser use tool (`browser_toolset_20260801`) can sit in one `tools` array with your custom tools and other Anthropic-provided tools. That includes the computer use tool, in any version your model accepts.

The two operate independently, and each has its own coordinate space. Browser coordinates are viewport pixels, positions within the visible page area. Computer use coordinates are pixels of the desktop screenshot. Your application should therefore interpret a browser click against the viewport and a computer click against the desktop image, and not pass a coordinate from one tool to the other unchanged.